Grace's design team uses an agent that depends on marketplace plugins. At startup the app shows a blank loading screen, and she can't tell users whether installation is progressing or which marketplace failed.

Setting the `CLAUDE_CODE_SYNC_PLUGIN_INSTALL` environment variable makes the TypeScript Agent SDK emit `SDKPluginInstallMessage` (`type: "system"`, `subtype: "plugin_install"`), which lets an application follow marketplace plugin installation before the first turn. The `status` field has four values. `started` and `completed` bracket the overall install, while `installed` and `failed` each report on one marketplace and include its `name`. The type also has an optional `error` string.

```typescript
// inside the loop over query() messages
if (message.type === "system" && message.subtype === "plugin_install") {
  console.log(message.status, message.name ?? "", message.error ?? "");
}
```

Grace can open her progress view on `started` and close it on `completed`.